A site reliability engineer named Tomasz is widening a login rule for his automated jobs from one workspace to several. He wonders whether the machine identity behind those jobs needs any setup in the new workspaces.

It does. In the public beta Anthropic Terraform provider, an `anthropic_federation_rule` mints access tokens that act as a target service account, each scoped to one workspace. When the rule is enabled via `workspace_ids` or `applies_to_all_workspaces`, that service account must be a member of the workspace the token is scoped to. The default workspace needs no extra step, because the service account is implicitly a member of it.

Rules that carry only the legacy `workspace_id` binding do not enforce this membership check. Tomasz should therefore confirm membership in each non-default workspace he adds, even if an older rule worked without it.